**Q: With workload authorization grants in self-hosted Claude Managed Agents, the token represents the user who kicked off the session, right?**

It's the agent that gets identified. In this beta feature, your self-hosted server signs a grant, which is a short-lived JSON Web Token (JWT), and that JWT names the agent, not a user. The server presents the grant to the authorization server that protects the MCP server and trades it there for an OAuth access token. So two tokens are involved: the grant your server signs, and the access token it gets back, which lets the agent call the MCP server.